The "Cowork" option in Claude's message box starts a Claude Cowork task, in which Claude carries out multi-step work on the user's behalf. On desktop, web and mobile, chat and Cowork share one home, so both begin from the same place. The user finds the message box, selects "Cowork" and describes the task. Selecting "Chat" returns to a regular conversation. Users who have the new Claude experience, which combines chat and Cowork, no longer see these two options.